**Memory tool: where the stored information lives**

The memory tool gives Claude a way to save information and retrieve it across conversations, using files that you control. Within the Claude API it belongs to the Anthropic-schema client tools. Anthropic supplies the schema and trains Claude on it, while your application performs each store or retrieve call and reports back through a `tool_result` block.